**Life of a fingerprint: three requests, step by step**

Following three calls to the Claude API shows what cache diagnostics, the feature that locates the cause of a prompt cache miss, records and when it records it.

**Request A has no `diagnostics` object.** The API keeps nothing for it. That object is the opt-in, so request A leaves no record that a later call could be compared with.

**Request B opts in.** There is no recorded predecessor, so it sends a null reference:

```json
"diagnostics": {"previous_message_id": null}
```

The API now stores a lightweight fingerprint and files it under the `id` of response B. The fingerprint consists of hashes and token-count estimates. Raw prompt content is never part of it.

**Request C points back at B.** It puts the `id` of response B in `diagnostics.previous_message_id`. The API builds a fingerprint for C, checks it against the stored one, and adds a `diagnostics` object to response C that describes the first point at which the requests diverge. Because C also carries the object, its own fingerprint is stored for the turn after it. This is why the object belongs on every turn, each time with the `id` of the response just before.

**Afterward.** Fingerprints are kept for a limited time only. They are scoped to your organization and workspace and serve no purpose other than this comparison.

That brief storage explains the feature's zero data retention (ZDR) status, which is qualified eligibility. Prompts and Claude's outputs are not stored, while the cryptographic hashes and token-count estimates are held briefly so the next request has something to be compared against. Restrictions apply to Covered Models.